gtm-conversion-tags-check belongs to Google Tag Manager Skills by PaidSync.ai, a plugin in the Claude marketplace, and checks every conversion tag in a Google Tag Manager container. Its scope includes Google Ads conversion and Conversion Linker tags, GA4 events, and event tags for Meta, LinkedIn, TikTok and Microsoft UET. It also checks the trigger that each tag fires on.